One per user per app is the ceiling for lasting links made through Sign in with Claude, which is in beta, when the sign-in requests only sign-in scopes. The owner of such a link is the individual user; no organization holds it. This user-owned record tying an app to a Claude account is named a sign-in connection, and a person never has two of them with the same app.